The Sales command-center page is one of the outputs of the rfq-to-quote skill in the Claude for Manufacturing plugin. It shows commercial performance for the period and carries the inquiry's intake record and the quote by reference. The page is an artifact that gets placed, and producing it writes nothing to any system. The skill points to `../../shared/command-center.md` for the details of the page.